To make a brand-new skill on Claude Platform, send a `POST` request to the root path of the Skills API, the set of endpoints that manages skills and their versions:

```
POST /v1/skills
```

This operation is named Create Skill. Of the two `POST` endpoints in the Skills API, it is the one that produces a skill; the other, Create Version, has a skill ID in its path and produces a version of that skill.